An LLM can correct itself after a failed tool call only if it can see the failure. A protocol-level error response in the Model Context Protocol (MCP) would keep it from seeing that. For this reason, version 2026-07-28 says that errors coming from the tool itself SHOULD be reported within the result of `tools/call`. The server returns a `CallToolResult` and sets its `isError` field to true.